A settings mismatch is one possible reason that real Claude API requests miss a pre-warmed prompt cache. The settings in question are thinking and effort. Both are rendered into the prompt, and prompt caching is a prefix match on the rendered prompt's exact bytes. If the `max_tokens: 0` pre-warm, the request that writes the cache before traffic starts, sends different values than production does, it can create an entry that production never hits. When troubleshooting such a miss, compare the `thinking` and `effort` values on both sides and make the pre-warm repeat those of the real requests.